**Q: I'm new to Claude Managed Agents. I ran the Sentry triage quickstart's `run_now.py`, the session finished, and for a moment there was no report file. Where does it go, and why the delay?**

The quickstart's agent writes `TRIAGE_REPORT.md` to `/mnt/session/outputs/`, and the Files API captures that directory automatically. Indexing can lag 1-3 seconds after the session goes idle, so a file list requested immediately may come back empty. `run_now.py` allows for this by retrying the empty list a few times before it gives up. If the script still finds no files after those retries, read the streamed transcript to see whether the agent actually wrote the file.